A help-desk technician at a university received a ticket: a geologist's research app took a long time to show any window the first time she started it on her Windows PC, and she suspected a broken installation.

The app was the Claude Science desktop app, opened on Windows from the Start menu or the desktop. On first launch it sets up the sandbox and downloads its app window engine, about 150 MB, from `downloads.claude.ai` before the window appears. A notice shows progress, and later starts are faster. After the window opens, the starter Python and R environments keep setting up in the background for several minutes. The technician could tell her that the wait was expected.

The standalone app has since closed. Access ended on December 16, 2026 (January 8, 2027 for Enterprise), and Claude Science is now in Claude.